**Q: `allowManagedModsOnly` and `allowManagedHooksOnly` look like the same thing. Are they?**

No, they differ in reach. A mod is a plugin that runs code inside Claude Code. `allowManagedModsOnly` is an option on the built-in guard, the policy mod loaded ahead of user-installed mods. With it in managed settings, Claude Code refuses users' own mods, so none of their hooks run, while users' settings hooks, status lines, and `/goal` keep working.

`allowManagedHooksOnly` is wider. Only your organization's mods and the mods built into Claude Code load, and a mod a user installed doesn't. It also blocks hooks in users' own settings files, so pick the guard option if those hooks should continue to run.